A working folder in Claude Cowork, the folder on the computer that Claude reads from and saves to, should cover one project or stream of work. Claude does not need the user's entire documents folder, only the folder with the files required for the task. Cowork performs best when that folder holds the right context: the source materials, the relevant documents and the templates.